`PerfField[]` is the type of `perf_fields`, the optional array in hillclimb v2 `state.json` that selects which runtime fields an eval report on Claude Platform surfaces. Each entry has an `id` and may have a `label` and a `unit`. When the array is absent, the renderer uses its default set: `cost_usd`, `in_tokens`, `out_tokens`, `web_searches`, `tool_calls` and `latency_s`.

```ts
{ id: string, label?: string, unit?: string }
```